Cloud account details can reach Anthropic through Claude Desktop usage analytics in a third-party (Desktop 3P) deployment. A Google Cloud resource path can include the project ID. An Amazon Bedrock inference profile ARN includes the AWS region and account ID, although Claude Desktop masks the account ID before sending in version 1.52386.0 and later. These values show up because the report names the model just as the provider or configuration does, in its model identifier field.